**Eight per-tool configs in the Anthropic Terraform provider's agent toolset**

Eight tools have a config of their own when agents are listed with the Anthropic Terraform provider (public beta). They are `read`, `write`, `edit`, `glob`, `grep`, `bash`, `web_fetch` and `web_search`, and each is a read-only nested attribute named after its tool. All eight appear in the entries of `items.tools.agent_toolset_20260401.configs`, a list in the `anthropic_beta_agents` data source. Two example paths:

```text
items.tools.agent_toolset_20260401.configs.bash
items.tools.agent_toolset_20260401.configs.web_search
```